The Security posture endpoint of the Compliance API is the tool for reporting across the organizations under a parent organization. One call covers one organization and shows its security control results at the time of the request, without history. Each control in the response has an `id`, a `display_name` and a `rating`. The rating is one of `passed`, `failed`, `not_attested` or `descriptive`.